A contractor named Dele runs his first network test for a client's Claude Code runners and sees a column of `FAIL` lines. He is about to start rewriting firewall rules.

He should first note which run this was. Setup for Claude Code's self-hosted Agent Proxy (public beta) starts with a control run of the egress check script, `egress-check.sh`, outside the runner egress rule that limits what runners can reach. Nothing is meant to be blocked there, so lines ending in `connects` or `answers` print `FAIL`, and that is expected.

The lines that deserve attention in the control run are those ending in `is blocked`. Such a line means Dele should fix the address it tests. If the client's network lacks that path altogether, he can ignore the line. Only the later run under the rule should be all `PASS`.